**A friend told me the Expo connector lets Claude answer app reviews, and doesn't just read them. True?**

True. The Expo connector's store feedback feature reads App Store and Google Play reviews and replies to them. The same feature reads crashes and TestFlight feedback. Its tools include:

- `appstore_reviews`
- `appstore_reply_review`
- `appstore_delete_review_response`

Replying applies to reviews, while crashes and TestFlight feedback are things the agent reads. Store feedback is one of the key features in the connector's Claude marketplace listing, alongside devices, builds and submissions, CI/CD workflows, observability and docs.